An engineering director wonders whether any company has kept an automated coding assistant working on a real repository for days rather than minutes. London-based iGent AI reported doing so with Maestro, its software engineering agent, described as an AI partner that transforms conversations into executable code.

In Anthropic's August 12, 2025 announcement, Sean Ward, CEO and Co-founder of iGent AI, said: "What was once impossible is now reality: Claude Sonnet 4 with 1M token context has supercharged autonomous capabilities in Maestro, our software engineering agent at iGent AI." He added that the leap "unlocks true production-scale engineering—multi-day sessions on real-world codebases—establishing a new paradigm in agentic software engineering."

These are Ward's claims about his own product. He credits the multi-day sessions to Claude Sonnet 4's 1 million token context window.